The default workspace in the Claude Console cannot be used with every program that Anthropic issues to an organization. Some programs do not allow assignment to it. When the default workspace isn't working with a program, an organization Admin has two options: assign a different workspace to the program, or create a new workspace.